Filtering by domain and limiting content size are both possible for an agent that fetches pages in Claude Managed Agents, though a domain list there must have no paths. Capping the number of fetches with `max_uses`, enabling `citations` and setting `cache_control` are not possible. The supported options, domain lists and `max_content_tokens`, are written on the `web_fetch` entry of the agent toolset.